**I wrote my `form_input` handler to read `target["x"]` and `target["y"]`, same as my click handler. Is that right?**

No, `form_input` doesn't accept coordinates. In Claude's browser use tool (`browser_toolset_20260801`), three members take only a reference target: `form_input`, `scroll_to`, and `file_upload` (an optional member, best left disabled unless you need it). That shape is called `RefTarget`:

```json
{ "type": "ref", "ref": "ref_2" }
```

The `ref` value is an element reference that your executor previously returned from `read_page` or `find`, so the handler should look it up in your mapping and act on that node. Your click handler needs a second look too: `left_click`, `right_click`, `middle_click`, `double_click`, `triple_click`, and `hover` accept a `RefTarget` as well as a coordinate, so branch on `target["type"]`.